**When transcript copies are made for a Workspace**

No copies of a Workspace's transcripts or cases, meaning Anthropic's safety findings about those transcripts, are made when the setting uses no External Storage; that state is `internal`. Copies that are sent to the External Storage identified by `external_storage_id` correspond to `external`. In the `anthropic_beta_workspace` data source of the Anthropic Terraform provider, with the `efs-2026-10-01` beta value set, both states are nested in `inference_data_privacy.transcripts_storage`.

```hcl
data "anthropic_beta_workspace" "ws" {
  workspace_id = var.workspace_id
  betas        = ["efs-2026-10-01"]
}

locals {
  no_copies = data.anthropic_beta_workspace.ws.inference_data_privacy.transcripts_storage.internal
}
```